**What's in the Commercial Legal plugin?**

The Claude marketplace listing for Commercial Legal shows nine items under "What's included." Six come first: amendment-history, cold-start-interview, customize, escalation-flagger, matter-workspace and nda-review. Between them they trace contract changes, write and adjust the team's practice profile, route issues to approvers, manage matter workspaces and triage inbound NDAs. The remaining three are agents. The deal-debrief agent surfaces recently signed agreements containing playbook deviations, playbook-monitor proposes playbook updates, and renewal-watcher posts upcoming items from the renewal register.